Platform availability for Claude's thinking feature, which lets Claude reason before it answers, extends beyond the Claude API. It is stable on Microsoft Foundry, Claude Platform on AWS, Amazon Bedrock, and Amazon Bedrock (bedrock-runtime). It is likewise stable on Claude Models on Google Cloud, in both the Anthropic managed and the Google managed versions.